**`organization_installation_preference_inherited` and what ends inheritance**

`organization_installation_preference_inherited` is the field on an organization-owned plugin that tells whether its organization-wide installation value comes from its marketplace's default. In the Plugins API for Claude Enterprise, inheritance stops when an organization-wide value is set on the plugin. The break can be reversed: removing the organization-wide setting returns the plugin to the marketplace default. For a member-owned plugin the field is `null`.